Claude Opus 5.6 uses the ID `claude-opus-5-6` on five platforms: the Claude API, Claude Platform on AWS, Claude Models on Google Cloud (Anthropic managed), Claude Models on Google Cloud (Google managed), and Microsoft Foundry. The ID is fixed, carries no date suffix and has no separate alias. On Microsoft Foundry, requests send the name of the developer's Claude Opus 5.6 deployment as the model ID. Amazon Bedrock's `bedrock-runtime` endpoint uses `global.anthropic.claude-opus-5-6` instead.